**Actions that Claude Code on the web confirms first**

Regenerating or deleting a scheduled task's API token started requiring a confirmation on December 1, 2026, with Claude Code 2.1.334. A second action in Claude Code on the web got the same treatment in cloud sessions, where no Undo was available for it. Its prompt can be dismissed for the future with "Don't show again". That action is Rewind.